`time` is the `order_by` value that makes Claude's Usage and Cost Analytics API (beta) return a time series, and it goes together with `time_bucket_width`. Rows are then delivered bucket by bucket. The newest bucket leads by default, and `order=asc` starts from the oldest. Inside any one bucket, the largest rows come first. In the Python SDK:

```python
import anthropic

client = anthropic.Anthropic()

rows = client.beta.organization.analytics.usage.list(
    starting_at="2026-09-01T00:00:00Z",
    ending_at="2026-09-08T00:00:00Z",
    time_bucket_width="1d",
    group_by=["model"],
    order_by="time",
)
```